**The task for my Claude Managed Agents agent is specifically to read pages from the web. How do I let it, and should I do the same for my other agents?**

In the `agent_toolset_20260401` toolset (beta `managed-agents-2026-04-01`), each web tool has an entry in `configs` with a `name` and an `enabled` flag. Because this job as described needs the web, set `enabled` to true on the tool it uses. This item goes in the `tools` array on `POST /v1/agents`:

```json
{
  "type": "agent_toolset_20260401",
  "default_config": { "permission_policy": { "type": "auto" } },
  "configs": [
    { "name": "web_fetch", "enabled": true },
    { "name": "web_search", "enabled": false }
  ]
}
```

Don't copy that to every agent. Enable `web_fetch` or `web_search` only where the described job requires web access. Agents with general-purpose or open-ended jobs keep both set to false.